**Q: Say our invention is a server-side algorithm with no observable output pattern, but it's strategically important. Will the invention-intake skill recommend going for a patent?**

Not without raising trade secrets first. The invention-intake skill, in the ip-legal plugin of Anthropic's claude-for-legal repository, tells Claude to flag detectability before strategic value. Detectability asks whether you could tell if a competitor infringed, and your example is one of the skill's low-detectability flags. According to the skill, an undetectable invention that would be "high strategic value" as a patent is usually of higher strategic value as a trade secret. Claude therefore must not recommend PURSUE, the verdict that warrants a prior-art search and attorney review, on an undetectable invention without addressing the trade-secret alternative.